# Why new instructions mean a new message thread

On a message thread (a Messages API beta, header `message-threads-2026-08-12`), `system` and `tools` travel only in the create request. Continue requests carry new messages and nothing of either field, so a thread keeps its system prompt and tools for life. Every route to different values passes through a new thread or no thread at all.

For the beta tool runner, which uses a thread by default in SDK releases with the thread helper on platforms that support threads, this rules out editing `system` or `tools` mid-run. Code that needs the edit creates a fresh runner for it, or disables the thread when creating the runner, as in Python's `tool_runner(..., thread=False)`.

The SDK thread helper enforces the same boundary by refusing such a turn once the thread has a response. It offers two exits: a new thread built from `params`, or a `fork` that is updated before its first turn.

Carrying a conversation across that boundary has a cost on nine models: Claude Haiku 5.5, Claude Sonnet 5.5, Claude Sonnet 5.6, Claude Opus 5.5, Claude Opus 5.6, Claude Mythos 5.1, Claude Fable 5.1, Claude Mythos 5.2 and Claude Fable 5.2. New `system` or `tools` values invalidate the `thinking` and `redacted_thinking` blocks already present, and the create request can fail with a 400. Sending the conversation without any of those blocks avoids the error; these models then reply without that earlier reasoning. The rule holds for a new runner as well as a new helper thread.

This separates the helper's two exits. A fork preserves the blocks, whereas `params` lets you remove them from `messages` before creating the thread.